An `ant` CLI profile named `cma-server` is the result of a developer's terminal login to a self-hosted Claude Managed Agents server. The profile gets written after a browser opens on the identity provider's sign-in page. Both actions come from a single command, `cma-server-admin login`, which each developer runs at the top level of the extracted archive with the server's URL as the argument:

```bash
./cma-server-admin login https://cma.example.com
```